After signing in with Anthropic's `ant` CLI, saying "Hello" to `claude-opus-5-6` over plain HTTP takes a single curl command. The shell substitutes the profile's access token into the `Authorization` header, and the JSON body goes to the Claude API's `/v1/messages` endpoint. This documented form omits the OAuth beta header, and `anthropic-beta: oauth-2025-04-20` is the thing to try if the status comes back as 401.

```sh
curl https://api.anthropic.com/v1/messages \
  -H "Authorization: Bearer $(ant auth print-credentials --access-token)" \
  -H "anthropic-version: 2026-10-21" \
  -H "content-type: application/json" \
  -d '{"model": "claude-opus-5-6", "max_tokens": 1024, "messages": [{"role": "user", "content": "Hello"}]}'
```